**Comparing classifications across a version history**

Listing a plugin's history may show early versions with a milder classification than recent ones, or with none. That difference can come from timing: the value is normally set at storage under whichever rules applied then, so it may fall short of an older version's true extent. A `null` on a version that predates component recording means unclassified, which is different from `contained`. Both cautions apply to the `reach` field in the Claude Enterprise Plugins API.